To show the right videos in a custom video session, a web app has to react as participants turn cameras on or off and as they join or leave. The Zoom Video SDK reports these changes as events, and the app has to listen for them and render video accordingly. This event-driven rule is stated in bold in `build-zoom-video-sdk-app`, the Video SDK reference skill of the partner-built Zoom plugin in Anthropic's anthropics/knowledge-work-plugins repository on GitHub.